Matching sessions to sandboxes comes first when you rescue `/workspace` files during a restore of self-hosted Claude Managed Agents on Kubernetes. You need each sandbox's name, its `anthropic.com/session-id` label, and its creation timestamp. On Google Kubernetes Engine (GKE), list the `sandboxes` resource and take the sandbox name from the `NAME` column. Elsewhere the name is in the `SANDBOX` column and the resource is `sandboxclaims`. Replace `cma` with the environment's namespace:

```bash
kubectl -n cma get sandboxclaims -o 'custom-columns=NAME:.metadata.name,SESSION:.metadata.labels.anthropic\.com/session-id,SANDBOX:.status.sandbox.name,CREATED:.metadata.creationTimestamp'
```